**Q: I run a small design studio and think about budgets all day. Does the creative AI Fluency course deal with the cost side of making work, or only the artistic side?**

Costs get their own tool. In the Claude Academy course "AI Fluency for creative work", the Production Lens covers two ideas. Production Constraints are the baseline costs of making creative work, and the course has you break them into three: Time, Effort, and Resources. Technological Complexity describes how technology acts on those constraints. For a studio project, that means sorting the costs into those three categories and then considering what a technology does to each one.